A dashboard that places Claude spending beside Claude adoption draws on two sources that update at different speeds. Token usage and cost usually appear within 4 hours, with 24 hours as the longest expected wait. Figures on user activity, active-user summaries, projects, skills, and connectors typically trail by a full day. Both sets come from the Claude Enterprise Analytics API for Claude Enterprise organizations, the first from its cost and usage endpoints and the second from its engagement and adoption endpoints. Nothing dated before January 1, 2026 is available.